**Server-managed changes that need approval**

Server-managed settings are the Claude Code policy fetched from the claude.ai admin console or a self-hosted Claude apps gateway. Some changes delivered this way need approval, with a hook or an `env` variable as examples. When Claude Code asks the developer to approve such a change, the change waits until the developer does so. The prompt isn't universal, because some kinds of sessions apply the change without asking.